**Q: Does the Transports WG own the MCP conformance suite? I want a reconnection scenario tested.**

It doesn't. Ownership of the Model Context Protocol (MCP) conformance suite is explicitly out of scope for the Transports Working Group, and the suite belongs to the maintainers of the Conformance Testing project. The Transports group acts as a contributor: it supplies transport scenarios and transport requirements to that project, in coordination with the maintainers. Reconnection is a transport-level topic within the group's scope, so your idea matches the kind of scenario it contributes, but the suite that would hold it is the Conformance Testing maintainers' to own.